# Questions about writing a computer toolset subclass in Python

These answers concern drivers for the beta `computer_toolset_20260801` in the Anthropic Python SDK. A driver is your class that carries out desktop actions for the model.

**Do I have to implement every tool?**
No. You can override any of `key`, `hold_key`, `type`, `cursor_position`, `mouse_move`, `left_mouse_down`, `left_mouse_up`, `left_click`, `left_click_drag`, `right_click`, `middle_click`, `double_click`, `triple_click`, `scroll`, `wait`, `screenshot` and `zoom`. Those you leave alone go to the API marked `enabled: false`. A backend with no middle button simply omits `middle_click`.

**What should a tool method return?**
Two tools, `screenshot` and `zoom`, return a `BetaScreenshotResult`. `cursor_position` returns a `BetaComputerCursorPositionResult`. The remaining tools either return nothing or return a single line of text for the model.

**My constructor takes a backend. What happens to the toolset's options?**
Accept them as keyword arguments and forward them with `super().__init__(**options)`.

**In what order should `close()` release things?**
Call the base class first, then shut down the backend:

```py
class MyDesktop(BetaAbstractComputerToolset20260801):
    def __init__(self, backend, **options):
        super().__init__(**options)
        self.backend = backend

    def close(self) -> None:
        super().close()  # waits for calls in flight
        self.backend.close()
```

Because `super().close()` waits for calls that are still in flight, putting it first keeps the backend available until they finish.

**Which base class works with `AsyncAnthropic`?**
Subclass `BetaAsyncAbstractComputerToolset20260801`. In that class the tools are `async def`, and so is `close`. The example above uses `BetaAbstractComputerToolset20260801`, imported from `anthropic.tools.computer`, whose methods are plain `def` and which is used with the `Anthropic` client.